Seeing a full working setup helps before building desktop automation with Claude, since the computer use tool leaves the execution of every action to the developer's application. Anthropic publishes a complete Docker-based implementation for getting started. To find it on GitHub, open the `anthropics/claude-quickstarts` repository and look in the directory named `computer-use-demo`.